A one-person shop produces a weekly football statistics newsletter with a home-built agent: a `while` loop, a folder of match files and a function that looks up fixtures. The owner wants an ordered route to managed infrastructure. Claude Managed Agents (beta) replaces the hand-written loop, and the migration has six steps:

1. Create an environment with the networking and runtimes that the agent needs.
2. Port the system prompt and tool selection to an agent definition.
3. Replace the loop with a session and its event stream.
4. Upload the match files through the Files API and mount them as `resources` (C#, Go: `Resources`).
5. Run the fixture lookup, a custom tool handler, in the event loop in response to `agent.custom_tool_use` events.
6. Run a test session before pointing production traffic at the migrated flow.

On Amazon Bedrock, parts of this process don't apply as written.